Whether a new development in a lawsuit or dispute warrants a reserve or disclosure is a decision left to the user. Claude's part is to raise the possibility that materiality has moved and to ask if the matter should be reclassified, after which the user responds. This division of roles is written into the list of things that the `/matter-update` skill does not do, in the litigation-legal plugin of Anthropic's anthropics/claude-for-legal repository.